A graduate student lets a language model choose its own next action, and his prototype keeps repeating itself until he kills it. He wonders whether practitioners ran into the same trouble and for how long.

Kay Zhu, co-founder and CTO of Genspark, did. The design is the ReAct-style agentic loop, in which a model decides each next step rather than following a fixed plan. It had been on Zhu's mind since 2023. "The idea is very elegant," he said. "If the model is powerful enough, it should be able to know when to call which tool and when to stop."

Zhu tested it against every new frontier model, roughly every three months, for two years. The failures were always the same: the model fell into infinite loops, hit the same error repeatedly, or failed to recognize when it had enough information to stop.